**Connector and plugin activity for an organization**

Plugin activity for an organization is served at `/v1/organizations/analytics/plugins` and arrives as `BetaAnalyticsPluginActivitiesPageCursor`, while connector activity is served at `/v1/organizations/analytics/connectors` and arrives as `BetaAnalyticsConnectorActivitiesPageCursor`. Both endpoints are read with GET. An Anthropic TypeScript SDK user gets the first through `plugins.list` and the second through `connectors.list`, two beta methods located under `client.beta.organization.analytics`.

```ts
// Plugin activity
client.beta.organization.analytics.plugins.list({ ...params })
// Connector activity
client.beta.organization.analytics.connectors.list({ ...params })
```